**Q: We pinned a design system so everyone sees it in their picker. I assumed that also shares it with everyone and gets logged as an organization pin. Right?**

Both assumptions are off. A pin for an artifact type has its own activity in the Compliance API feed (`GET /v1/compliance/activities`): `claude_artifact_type_pin_updated`, object `ClaudeArtifactTypePinUpdated`. It records that an artifact was pinned or unpinned for an artifact type, and your design-system picker case is an example. Its `action` is `"pinned"`, `"unpinned"` or `"unspecified"`, and `type_claude_artifact_id` is the tagged ID of the published artifact that defines the template the pin belongs to. Pinning doesn't change who can open the artifact, and neither artifact named in the activity is modified.